# Case study: a refactor that changed the Bedrock target

A team manages Claude Managed Agents on Amazon Bedrock with the Anthropic Terraform provider, and wants to turn two literals into variables:

```hcl
provider "anthropic" {
  platform       = "bedrock"
  aws_region     = var.region
  aws_account_id = "123456789012"
  workspace_id   = var.project_id
}
```

The original values were `"us-east-1"` and `"proj_01AbCdEf23GhIj"`. Consider three ways the change could go wrong.

*The `workspace_id` line is deleted as clutter.* The block stays valid, since the argument is optional here, but it now means something else. Without it the provider targets the Amazon Bedrock project named `default`. A different project has to be stated by its ID, which starts with `proj_`.

*`project_id` receives a value with a character missing.* The provider makes no check that the project exists. The problem shows when a run reads or deletes a resource: it ends with `Cannot tell whether the resource exists`.

*`region` receives a region where this AWS account doesn't have Claude Managed Agents.* Reads and deletes end with the same message.

In the last two cases Terraform's state, its record of managed resources, still lists the resource. The remedy is to compare `aws_region` and `workspace_id` with the intended values and repeat the command. The message says only that the provider couldn't determine whether the resource exists, so `terraform state rm` is reserved for a resource that is in fact gone.